**Prompting the `pdf` skill: short or detailed**

The `pdf` skill, Anthropic's Claude Skill for generating PDF documents through the Claude API's Skills beta, works with two styles of prompt in the October 2025 Claude Cookbook Skills introduction (Python, default model `claude-sonnet-4-6`). The first is a single line:

```python
prompt = "Create a professional invoice PDF for $500 consulting services"
```

The second spells out the content, as in a receipt that lists the company, date, receipt number, customer, items, subtotal, tax and total. That receipt example is intentionally kept simple to ensure clean formatting.